**Graded scores and runtime measurements in hillclimb evals**

A hillclimb eval produces two families of numbers, and the `hillclimb/v2` schema for `state.json` declares each family with its own type. A `Metric` names something that every example is graded on. A `PerfField` names a runtime field to surface in the report.

The richer type is `Metric`. Its `kind` decides the form in which a score reaches the reader. A `"binary"` metric is shown as a percentage with the count behind it, written n/N. A `"float"` metric is summarised as mean±sd. A `"judge"` metric is also a float score, but each rep (one repeated run of a case) carries an `explanation` with it.

The kind also sets the default ceiling. Unless `scale` is given, the raw range is taken to end at 1 for binary metrics and at 10 for float and judge metrics. Every other upper bound, whether 5 or 100, must be written out.

Consider a grader that rates how error-ridden a response is from 0 to 5, where a smaller number is the better result:

```json
{ "id": "errors", "kind": "float", "scale": 5, "better": "lower" }
```

Both optional fields here correct a default. Without `scale`, the float ceiling of 10 would apply to a range that stops at 5. Without `better`, the metric would be read as `"higher"`, the opposite of what the grader means.

`PerfField` is much smaller:

```ts
{ id: string, label?: string, unit?: string }
```

It has no kind, scale or direction. A string `id` is enough, and the optional `label` and `unit` strings give the field a name and a unit, as in `{ "id": "latency_s", "label": "Latency", "unit": "s" }`.